Sofía, a systems administrator at a manufacturing company on Claude Enterprise, wants to change her organization's plugin catalog default from a terminal right now, with no SDK or project setup.

A single curl call to the Plugins API's Update Plugin Marketplace endpoint does it. She exports `MARKETPLACE_ID` with the marketplace's ID (it starts with `marketplace_`) and `ANTHROPIC_API_KEY` with an Admin API key that has the `write:plugins` scope, then runs:

```bash
curl https://api.anthropic.com/v1/organizations/plugin_marketplaces/$MARKETPLACE_ID \
    -H 'Content-Type: application/json' \
    -H 'anthropic-version: 2026-10-21' \
    -H "Authorization: Bearer $ANTHROPIC_API_KEY" \
    -d '{
          "default_installation_preference": "available"
        }'
```

This makes `available` the organization-wide setting for every Plugin in that marketplace lacking its own, including later additions. The request omits the optional beta header, so `anthropic-version` is required. Once set, the default can be changed later but never removed.